A non-zero exit right at startup of the Claude Managed Agents dispatcher for Kubernetes can come from a failed `work/stats` request. That call is made for `ANTHROPIC_ENVIRONMENT_ID` at `ANTHROPIC_BASE_URL`, and no other host is tried as a fallback, so the dispatch loop starts only once it succeeds there. The check belongs to `cma-dispatcher serve`, which can also be invoked as just `cma-dispatcher`.